Wide S3 and KMS rights, or permission to create IAM roles, give a person in the AWS account behind an Enterprise Frontier Safeguards (EFS) bucket considerable reach. They can read transcripts, review files and file metadata, delete files and sever Anthropic's access, which is worth weighing before the account is shared. That account's root administers the bucket's encryption key: symmetric, for encrypt and decrypt, rotated, with a 30-day deletion window, and usable by S3 for inventory reports. The EFS Terraform file declares it as `aws_kms_key.retention`.